About 67k rows fill the `stock_levels` CSV in the inventory data of Anthropic's StockPilot workshop. File size of that kind is the stated justification for having one script load the data once instead of paging through it with repeated tool calls. The weekly-report skill in the anthropics/cwc-workshops repository makes this argument and describes tool-call paging as exactly the pattern it was written to replace.